**`count_tokens` in the `voyageai` Python package**

`count_tokens` is a method on the client object of `voyageai`, the official Python package for Voyage AI embeddings. It counts the tokens in a string before that string is embedded, that is, converted into a numerical vector. The text is passed inside a list, not as a bare string. The Claude Cookbooks embeddings guide demonstrates it by creating a client and storing the result in `total_tokens`:

```python
import voyageai

vo = voyageai.Client()
total_tokens = vo.count_tokens(["Sample text"])
```